# Troubleshooting: a card was declined on a Claude purchase

**Symptom.** A person tries to pay Anthropic for Claude, and the card transaction is declined.

**What Anthropic can see.** The issuing bank, meaning the bank that issued the card, does not send Anthropic detailed information about the specific reason for a decline. The cause therefore has to be found by checking the common factors and by asking the bank.

**Common causes to check.**

1. The billing location is not one that Anthropic supports.
2. The billing address differs from the address on file with the bank.
3. A required 3D Secure (3DS) verification, the authentication step that some transactions require, was not completed.
4. The payment method is not one that Anthropic accepts.
5. The payment method lacks the funds to cover the total amount of the purchase.
6. A temporary technical issue or network disruption interfered with the transaction.

**If nothing on the list stands out.** Use another payment method to complete the purchase if one is available. Attempting the same transaction again at a later time can also be worthwhile, because declines caused by temporary technical issues or network disruptions may resolve on their own.

**Asking for the reason.** Contact the issuing bank directly and ask why the transaction was declined. The bank may be able to provide additional information or insights that help resolve the issue.

**Escalation.** Anthropic's support team is the next contact when the billing location, billing address, 3DS verification, payment method and funds have all been checked, the payment has been retried, the bank has been contacted, and the difficulty remains.